`session_thread_id` links a `session.thread_status_idle` event to its thread in Claude Managed Agents (beta). The field is `sessionThreadId` in Java, `sessionThreadID` in PHP, and `SessionThreadID` in C# and Go. A client reconnecting to a session with async tools uses it to find an idle thread's latest such event. If that event has `retries_exhausted`, the client drops the thread's calls, because the server closes them when the thread next runs. Calls from a `terminated` thread are dropped as well, since that thread accepts no further input.